**Q: What macOS permissions does the computer-use-best-practices agent need, and is flipping the switches enough?**

The computer-use-best-practices quickstart in anthropics/claude-quickstarts needs two permissions granted to your terminal under System Settings → Privacy & Security: Screen Recording, for screenshots, and Accessibility, for mouse and keyboard control. Flipping the switches is not enough. You must then fully quit and reopen the terminal so macOS picks up the change. The agent's preflight check opens both settings panes for you on the first run, or you can jump there yourself:

```bash
open "x-apple.systempreferences:com.apple.preference.security?Privacy_ScreenCapture"
open "x-apple.systempreferences:com.apple.preference.security?Privacy_Accessibility"
```